An astronomy club's question bot, written in Python, switched from complete replies to streamed ones. It kept two handlers, `except anthropic.EnforcedSpendLimitReachedError` and `except anthropic.RateLimitError`, yet failures in the middle of an answer now crash the bot.

Once a Claude API stream is under way, a failure arrives as an error event inside the stream. Its HTTP status is the stream's 200, or it is missing. A branch tied to one status or to one error code's class therefore never matches it. The Python SDK raises every such event as `anthropic.APIStatusError`, and `e.type` separates the cases. That attribute holds one of the error types that the Claude API also uses for HTTP errors. With the latest SDK version, the bot adds this branch below the other two:

```python
except anthropic.APIStatusError as e:
    if e.type == "overloaded_error":
        print("\nOverloaded:", e.api_message)
    else:
        raise
```